**Do I have to email Anthropic to get our Claude API ceiling lifted?** *At my last job, every vendor limit change went through an account rep. I assumed this would be the same.*

You can make the request yourself in the Claude Console. Open the Rate limits page (platform.claude.com/spending/rate-limits) and choose **Request tier increase**. That one button handles higher rate limits, which cap usage over a period of time, and a higher monthly spend cap, which is the most your organization can spend on the API in a calendar month.

Anthropic support can raise limits too, and support.claude.com is the place to go when the need is urgent. On Claude Platform on AWS the button is different: it's labeled **Request higher limits**.